`ElasticsearchBM25` is the Python class that implements Contextual BM25 in the Claude Cookbook guide "Enhancing RAG with contextual retrieval" (published September 13, 2024). Contextual BM25 is keyword ranking run over both a document chunk and the context generated for it. The class opens a client on `http://localhost:9200`, so Elasticsearch must already be running locally. Its index name defaults to `"contextual_bm25_index"`, and the constructor calls `create_index()` right away.

```python
from elasticsearch import Elasticsearch
from elasticsearch.helpers import bulk

class ElasticsearchBM25:
    def __init__(self, index_name: str = "contextual_bm25_index"):
        self.es_client = Elasticsearch("http://localhost:9200")
        self.index_name = index_name
        self.create_index()
```